Developers choosing where to run a Claude application that reuses uploaded files have four supported options. They can call the Claude API directly, go through Claude Platform on AWS, use Microsoft Foundry (hosted on Anthropic), or use Claude Models on Google Cloud (Anthropic managed). The feature behind upload-once, reference-by-ID file handling is the Files API, and it is listed as stable on every one of these platforms.